Per-message effort on the Claude API varies the effort level between user turns, and it depends on something deciding which turns are hard. One option is the task type, in cases where the application knows it. The other is a classifier that labels each turn. A classifier is not free in latency terms: the time it takes counts toward the wait, and its mistakes count toward the result.